Two matching codes, one in the app and one in the browser, tie a browser sign-in to Claude Desktop the first time someone connects with Claude for Government. The user compares them and selects Approve only after entering a work email, selecting Continue, signing in as they normally do at the agency, and acknowledging the system-use notification. If the app then asks to confirm the account, the user checks that the email address is theirs and selects Continue. The code is called the pairing code, and it appears when the user selects Sign in with your organization.